**What `regenerate_signing_secret` changes for deliveries**

`regenerate_signing_secret` is the Admin API action that swaps the secret used to sign deliveries to an organization webhook endpoint (Claude API, beta):

```
POST /v1/organizations/webhooks/{webhook_endpoint_id}/regenerate_signing_secret
```

The earlier secret stops working at once. Everything delivered from that moment is signed with the replacement, and that includes retries of events first attempted before the change. Update your receiver with the new secret right away.